Process and Informational SEPs are two types of Model Context Protocol (MCP) proposal that, under SEP-3398 (accepted 2026-10-14), can take effect once they are accepted and their implementation requirements are complete. MCP extensions likewise retain a publication lifecycle of their own. Core Maintainer review of all of these still follows the scheduled window, from 6 to 2.5 months before a release. Specification freezes apply to the scope of the specification release that is being prepared.